**A per-device credential that lasts an hour**

Short-lived access tokens issued to each device can replace an API key embedded in an iOS or macOS app, with usage billed to the developer's workspace and no proxy to operate. On Claude Platform this approach is called App Attest, and it counts as a distinct way to authenticate, separate from API keys. Apps get it from the Claude for Foundation Models Swift package (beta, OS 27 betas required, APIs subject to change). It covers only requests to `api.anthropic.com`. The Simulator and hardware without a Secure Enclave cannot attest, so Simulator development still uses an API key.